Why does a short message measure larger than expected? The owner of a pet-sitting marketplace asks this after checking the size of the booking assistant's requests before sending them. He worries that he is paying for text he never wrote.

The measurement comes from the Claude API's token counting endpoint, `messages/count_tokens`. Its counts might include tokens that Anthropic adds automatically for system optimizations. These system-added tokens can appear in `input_tokens`, but they are not billed. Billing reflects only the developer's own content.

For the marketplace, a pre-send count may therefore sit above the number of tokens charged, and a cost forecast built on it should allow for that. The count is also an estimate: the input tokens used when the message is created might differ by a small amount.